**The Zoom plugin's page on the OAuth `state` parameter**

The Zoom plugin is a partner-built Claude plugin in the GitHub repository anthropics/knowledge-work-plugins, made for planning, building and debugging Zoom integrations. Among its files is an OAuth concept page, `skills/oauth/concepts/state-parameter.md`, titled "State Parameter (CSRF Protection)". The page teaches that the `state` parameter prevents Cross-Site Request Forgery (CSRF) attacks in OAuth flows. It covers an attack scenario without `state`, the protection that `state` provides, an implementation in JavaScript and a list of common mistakes.